Suppose an MCP tool has to elicit input from the client before it can start an asynchronous task. The recommended order is to finish all of that back-and-forth synchronously and only then hand out the task. In SEP-2663 (Model Context Protocol Tasks Extension, created 2026-04-27, Final and kept as a record of the accepted design), this is a SHOULD-level requirement: multi round-trip request (MRTR) exchanges, carried by `InputRequiredResult`, are all resolved before the server sends `CreateTaskResult`.